As the only engineer at a language-tutoring startup, Tomasz has a mixed list for the week. He must tidy the team's reports, switch a new feature on, check a test of two page designs, gather learner feedback, chase a crash, and watch what the AI tutor costs. All of it lives in PostHog, and he wonders how much he could handle from Claude.

The PostHog connector's Claude marketplace listing names a capability for each job. According to the listing, users can build and manage dashboards and insights, control feature flags, and run and monitor experiments. They can also create and analyze surveys, track errors, explore logs, and monitor LLM costs, meaning the costs of large language models.

For Tomasz, error tracking and logs apply to the crash, surveys to the feedback, and LLM cost monitoring to the tutor. The listing says that this work happens through natural conversation.